A pop-up appeared right after Yuki Tanaka, a court IT specialist, signed in on a laptop she had configured by hand for Claude for Government. She pressed Esc out of habit, Claude Desktop quit, and the same pop-up returned at the next launch.

The window is titled **Apply settings from your organization?** and cannot be skipped. Pressing Esc, closing it, or choosing **Quit** exits the app, and the question comes back when the app opens again. None of the organization's settings take effect until someone clicks **Allow**.

The window lists a **Gateway base URL**, which is the address Claude for Government sends the app to use for model inference. Yuki expands that entry, confirms the address is on her agency's Claude for Government host, and only then clicks **Allow**.